**Q: Which tools does a Claude Managed Agents agent get out of the box? I assumed I had to opt in to each one.**

It works the other way around. In Claude Managed Agents (beta), the agent toolset `agent_toolset_20260401` turns on all eight built-in tools unless you say otherwise:

- `bash` executes any command, including requests to allowed hosts.
- `write` and `edit` modify files in the sandbox.
- `read`, `glob` and `grep` read files in the sandbox.
- `web_fetch` and `web_search` bring back web pages and search results by way of Anthropic's servers.

To get opt-in behavior, set `default_config.enabled` to `false` on the toolset, then add an entry to `configs` with `enabled` set to `true` for each tool the agent needs. A support agent that drafts replies and consults a help center needs only `read`, `write` and `web_fetch`.